A game studio programmer, Tomasz, starts Claude Code against the studio's Microsoft Foundry resource and sees a line that begins `Switched to <fallback> because <model> is not available`, with real model names filled in. He never chose that model and wants to know what happened.

His setup has no pinned model versions, so an alias such as `opus` resolves to Claude Code's built-in default for Microsoft Foundry. When the resource has no deployment for that default, there are two possible outcomes: Claude Code switches to an older model and shows that message, or the request fails.

The fix is to set the matching model variable to a deployment that the resource really has. For an Opus deployment named after its model ID:

```bash
export ANTHROPIC_DEFAULT_OPUS_MODEL='claude-opus-4-8'
```

Sonnet and Haiku deployments use `ANTHROPIC_DEFAULT_SONNET_MODEL` and `ANTHROPIC_DEFAULT_HAIKU_MODEL`.